"Revenue grew 23% YoY" and "Revenue by Month" could head the same chart, but only the first states an insight, so it is the preferred title. Details such as where the data came from, which filters were applied and what dates are covered go into the subtitle as context. The comparison comes from the typography principles in the data-visualization skill, found in Anthropic's Data Analyst plugin (anthropics/knowledge-work-plugins).